**A conversation at the whiteboard: evidence before adding a second Claude model**

Priya had sketched an agent built on two Claude models, and Tomas asked where the layout came from.

"From Anthropic's webinar 'Building on the Claude Platform,'" she said. "It walks through the advisor pattern and the orchestrator pattern. Those are the two multimodel shapes Anthropic measured for trading cost against intelligence."

"And yours is which?"

"An orchestrator: one model directing subagents. Anthropic ran it on Claude Managed Agents from October 21 to 23, 2026, on 134 coding tasks. Claude Opus 5.5 at `medium` effort with Claude Haiku 5.5 subagents and no added prompt cost 30% less than Claude Opus 5.5 alone at `medium`, and passed 3.3 percentage points fewer attempts."

Tomas pointed out that multimodel levers are narrower than prompt caching and count as tradeoffs. He wanted to know whether a single, better-chosen model would do.

"Then we score the candidates the way the guide 'Choosing the right model' does," Priya said. "It evaluates the Claude family on capability, speed and cost. For high-volume work with outputs we can check, Claude Haiku 5.5 is the one to try first."

"How do we tell which change earned which saving? If we alter three things at once, we learn nothing."

She opened platform.claude.com/cookbook/cost-optimization-cost-optimization. "This cookbook is a notebook we can run. It takes a working agent, introduces the cost levers one by one, and gives cost per task after each. We copy that method for our own agent."

They agreed to run the notebook on Monday, compare single models on cost per completed task next, and test the orchestrator last.